**Q: I switched thinking `display` to `"omitted"` and my streamed answers feel snappier, but the cost looks the same. Is that a billing bug?**

No, both observations match how the Claude API works. Thinking is the reasoning Claude does before it answers, and `display` controls how much of it you see. With `"omitted"`, the API sends no thinking text ahead of a streamed answer, so the answer can start sooner. That is the speedup you noticed, and it applies to streaming.

The bill doesn't move because you pay for the full thinking with any `display` value. Hiding thinking changes what is sent to you, not what is charged.